An AWS architect named Luis has created two application inference profiles in `us-east-2`, one for Claude Opus 4.7 and one for Claude Opus 4.6. He wants developers to pick a version from a menu in Claude Code and have the traffic reach the right profile, without anyone pasting long identifiers.

Claude Code on Amazon Bedrock handles this with `modelOverrides` in the settings file. Each key is a model version, and each value is the application inference profile ARN for it:

```json
{
  "modelOverrides": {
    "claude-opus-4-7": "arn:aws:bedrock:us-east-2:123456789012:application-inference-profile/opus-47-prod",
    "claude-opus-4-6": "arn:aws:bedrock:us-east-2:123456789012:application-inference-profile/opus-46-prod"
  }
}
```

Luis substitutes his own ARNs for the sample ones. Once a developer selects Opus 4.7 or Opus 4.6 in the `/model` picker, Claude Code calls Amazon Bedrock with the ARN mapped to that version.